A question like "Who are we missing at acme.io?" is answered in five stages. Known contacts come first: a `commonroom_list_objects` call returns each one's title, Spark persona, scores and recent activity. Role mapping follows, then naming the gaps, then finding candidates for every gap, and finally saving the chosen people. This sequence is the buying-committee workflow that the Common Room plugin's account-research skill, in Anthropic's knowledge-work-plugins repository, gives Claude as Step 5.5.